**I'm new here and keep seeing "dreams" mentioned in the Claude API. What is a dream, exactly?**

A dream is an asynchronous job. It reads a memory store together with past sessions, then writes a reorganized version of that memory store. In API responses it appears as a `BetaDream` object with `type` set to `"dream"` and an ID of the form `drm_...`. Since the work is asynchronous, a dream carries a `status` such as `pending`, `running`, `completed`, `failed` or `canceled`. By default the reorganized result goes to a new memory store and the input store is left alone. Dreams belong to the Dreams API, which is in research preview, so request and response shapes may change without the deprecation period that stable endpoints get.